**`depth=1`, `depth=0`, and nothing else**

`depth` sets how far below `path_prefix` (the directory being listed) a memory listing reaches in a Claude Managed Agents memory store, a beta collection of path-addressed text documents. Passing `1` yields only the immediate children. Passing `0` is equivalent to leaving the parameter out and returns the entire subtree. Every other number, `2` included, produces a `400` error. In Python:

```python
page = client.beta.memory_stores.memories.list(
    store.id,
    path_prefix="/preferences/",
    depth=1,
)
```